To show every layer of a job, build or request together, the first figure draws one swimlane per layer role, ordered from the outermost inward, over a common x-axis in absolute time. Its right edge has an "as of" marker, a legend appears on the chart itself, and the caption identifies the lanes and the meaning of each colour. In Anthropic's claude-tag-oncall plugin, this is the overview, chart 1 of the time chart.